A page size set with `limit` can leave some of a workspace's rate-limit entries unreturned by `GET /v1/organizations/workspaces/{workspace_id}/rate_limits`, the Claude API's beta List Workspace Rate Limits endpoint. Getting the rest means repeating the request with a cursor, an opaque string taken from the previous response, until the response carries `null` in its place. The cursor is read from the response field `next_page` and sent in the query parameter `page`.